**Q: Which ClaudeForFoundationModels release added Opus 5.6?**

Version 0.2.4, released on 2026-12-21. That release of ClaudeForFoundationModels (the anthropics/ClaudeForFoundationModels repository) added three Claude models together: Opus 5.6, Sonnet 5.6 and Fable 5.2. Whichever of the three you want to use, 0.2.4 is the release that introduced it.

Don't confuse these with the similarly numbered models that arrived earlier. `claude-opus-5-5` was added in 0.2.1 on 2026-09-22, `claude-sonnet-5-5` in 0.2.2 on 2026-09-28, and `claude-fable-5` and `claude-fable-5-1` in 0.2.0 on 2026-09-09.